**Q: Got a 409 `plugin_name_taken` creating a plugin. Meaning?**

The name in your manifest is already in use in the plugin marketplace you are uploading to. In the Claude Plugins API (Claude Enterprise organizations only), a Plugin's `name` must be unique within its marketplace, so Create Plugin (`POST /v1/organizations/plugins`) refuses a duplicate with HTTP 409 and the `error_code` `plugin_name_taken`.

When it is a Plugin that holds the name, the error tells you which one: its ID is in `details.plugin_id`. That ID is supplied only in that case, so code that handles the error should not count on it always being there.